**Claude Code message: "This conversation is already open in another running Claude session"**

The full text reads "This conversation is already open in another running Claude session — use that one, or close it and try again". Claude Code shows it when you open a stopped session's row in agent view and another background session, a session that runs without an interactive terminal of its own, holds the saved conversation. Either work in that other session, or stop it and then open the row again.